**Help desk here. How do we recognize a Claude Code ticket that's really an IP block from our Claude Enterprise settings?**

Ask the user for the exact error. Someone blocked by the Claude Enterprise IP allowlist (beta) sees a 403 API error in Claude Code with this message:

```
Your IP address isn't in this organization's allowed range.
```

The allowlist covers Claude Code when users sign in with their Claude account. The message means the user's public IP address isn't in the ranges that the organization allows, so they need to connect through a listed network. On the web and in the desktop apps, the same block appears instead as a page titled **Your current network can't access this organization**.